The `ncr-writeup` skill, part of Anthropic's Claude for Manufacturing plugin, writes the nonconformance report (NCR), the formal record that something did not meet its requirement. When it comes to naming that requirement, the skill tells Claude to locate the drawing, spec or clause and cite four things: the document, the locator inside it, the characteristic, and the stated value. The citation is made at the revision the part was actually built to, not at the current revision of the document.